**The `anthropic-version` header on `GET /v1/compliance/activities`**

`anthropic-version` names the version of the Claude API that a request uses, and it should carry an available version on every call. On the Compliance API endpoint `GET /v1/compliance/activities`, any other value, an empty one included, produces a 400 error. Leaving the header out makes this endpoint assume `2023-06-01`, though some other Compliance API endpoints answer a missing header with a 400 instead.

```
GET /v1/compliance/activities
anthropic-version: 2023-06-01
```